**A trailing slash or port breaks an MCP client's login**

Small URL differences can stop a Model Context Protocol (MCP) client from authorizing. A trailing slash present in the `client_id` value but absent from the hosting URL, or the reverse, is a mismatch, because the two must be identical. A redirect URI in the request that is missing from `redirect_uris` also fails. Ports matter on some authorization servers even for loopback IP addresses, although any port should be accepted there. These are the checks to make when the client metadata document is reported as invalid.